**Fewer files returned than IDs requested on the Claude API**

A lookup by ID on the Claude API can come back with fewer entries in `data` than the number of IDs sent. The missing entries are not on a later page, because this kind of request always yields a single page with `next_page` null. They are absent because IDs that match no visible file, deleted files among them, are left out silently. This is the behavior of the `ids[]` parameter on List Files, `GET /v1/files`. Comparing the returned `id` values with the requested ones shows which did not resolve.